A support engineer named Tomás has three MCP servers connected to Claude Code, and each of them occasionally asks him to fill in a form. His checking script only makes sense for answers going to the issue tracker, so he planned to begin it with a test for which server was asking.

He can filter in configuration instead. An `ElicitationResult` hook runs after a user responds to an MCP elicitation (a server's request for input), and its `matcher` field matches against the MCP server name. With the server named `issue-tracker`, his settings file contains:

```json
{
  "hooks": {
    "ElicitationResult": [
      {
        "matcher": "issue-tracker",
        "hooks": [
          {
            "type": "command",
            "command": "${CLAUDE_PROJECT_DIR}/.claude/hooks/check-answer.sh",
            "args": []
          }
        ]
      }
    ]
  }
}
```

Claude Code now runs the script for responses to `issue-tracker`, and responses to the other two servers don't match.